The winner's-curse gap, as the `sim_finalize` prompt of the Clinical Trial Forecast skill (anthropics/life-sciences) defines it, is the observed effect conditional on success minus the true median effect. The same prompt defines the most likely observed outcome band as the central 50% of the observed effect over all simulations. Its `winners_curse.png` figure overlays the distribution of the true effect across all iterations with the observed effect conditional on success, and annotates the gap between the two medians.